**What's the dated snapshot ID for Claude Opus 5.6? I want to pin it rather than use an alias.**

There isn't one. The ID `claude-opus-5-6` is fixed: it carries no date suffix, and no separate alias exists beside it. The same string identifies Claude Opus 5.6 on these platforms:

- Claude API
- Claude Platform on AWS
- Claude Models on Google Cloud (Anthropic managed)
- Claude Models on Google Cloud (Google managed)
- Microsoft Foundry

Two platforms need extra care. On Microsoft Foundry, you create a Claude Opus 5.6 deployment, and requests send that deployment's name as the model ID. Amazon Bedrock uses a different ID, `global.anthropic.claude-opus-5-6`, on its `bedrock-runtime` endpoint.